Consider a Claude Platform organization whose research workspace has six active MCP tunnels and whose support workspace has four. Someone working in the support workspace sees four entries in the Claude Console **MCP tunnels** list. The Claude Managed Agents MCP server picker likewise offers only that workspace's tunnels. The organization has no room left all the same, since six plus four reaches the limit. That limit is the organization-wide cap of 10 active tunnels, which is summed across every workspace.